**`inference_geo` and model updates in Managed Agents**

`inference_geo` pins where inference runs, and it lives in the `model` field of a Claude Managed Agents (beta) agent. Leaving it out of an update to a new model removes the agent's pin. One case differs: if the agent lists other agents that have the same pin, the API returns a 400 error instead, so the pin has to be sent. A Python update of a retrieved `agent` that keeps a `"us"` pin:

```python
client.beta.agents.update(
    agent.id,
    version=agent.version,
    model={"id": "claude-opus-5-6", "inference_geo": "us"},
)
```